**An accepted request is not proof of full support**

A request carrying `"resumption": {"type": "enabled"}` goes through on the Claude API even when the model predates Claude Opus 4.8 and Claude 5. Such a model can pause at just one kind of point, immediately following a server tool call or result. A long response with no server tool activity therefore has nowhere to pause on these earlier models. Support for the Resumable Messages beta covers Claude Opus 4.8 and Claude 5 and later.